`com.anthropic:anthropic-java-mcp:3.27.0` supplements the base Anthropic Java SDK and doesn't replace it. The artifact holds the client-side MCP helpers, which convert between Model Context Protocol (MCP) types and Claude API types. It requires Java 17 or later, even though the base SDK supports Java 8. Keep both dependencies, whether the build uses Gradle or Maven. In Gradle:

```kotlin
implementation("com.anthropic:anthropic-java:3.27.0")
implementation("com.anthropic:anthropic-java-mcp:3.27.0")
```